A developer calling Claude through Amazon Bedrock may care most about availability, or may want a guarantee about which geographic regions the data passes through. Bedrock has an endpoint type for each goal, beginning with the Claude Opus 4.5, Sonnet 4.5 and Haiku 4.5 models. Guaranteed routing through specific regions comes from a regional endpoint, while dynamic routing aimed at maximum availability comes from a global endpoint.